The word "allowed" in `thinking_mismatch_allowed` describes what happened to the block. It failed the preserved-thinking prefix check, which compares the conversation you sent with the one recorded in the block's `signature`, but the Claude Messages API returned no error. The model received the block unchanged, and the block was billed. You find this type in the `input_transformations` response array under the beta header `thinking-binding-controls-2026-08-01`. One case that can produce it is a request to Claude Fable 5.1 that leaves `thinking.block_binding.prefix_mismatch_behavior` unset.